A contractor maintaining a math-puzzle site had Claude regenerate entire source files to fix single typos, then overwrote the originals. He wanted smaller, targeted changes.

Claude Platform's text editor tool provides edit commands for that. `str_replace` replaces old text with new text, and `insert` adds text at a specific line number. A request from Claude to add a missing colon looks like this:

```json
{
  "type": "tool_use",
  "id": "toolu_01A09q90qw90lq917835lq9",
  "name": "str_replace_based_edit_tool",
  "input": {
    "command": "str_replace",
    "path": "primes.py",
    "old_str": "for num in range(2, limit + 1)",
    "new_str": "for num in range(2, limit + 1):"
  }
}
```

His application pulls out the file path, the old text (`old_str`) and the new text (`new_str`), performs the replacement in the file, and returns the result to Claude. The old text must match exactly, including whitespace and indentation.